**Q: We're upgrading the model behind our agent. I gather the single-agent-loop-kit wants us to retest each skill rather than assume it's still needed. Correct?**

Correct. Step 3 of Anthropic's single-agent-loop-kit has a with-and-without test for each skill, and the upkeep step, Step 5, says to keep that test for every skill. At each model upgrade you rerun it, and any skill the model no longer needs is retired. A model change is also one of the occasions for running through the whole upkeep step again. Retiring a skill alters what every task sees, so the removal belongs in the round's gathered change, which gets its own variant and comparison.